Recordings were made of keynotes, demos and conversations with the teams behind Claude at a developer conference that Anthropic held in San Francisco, and Anthropic described them as "ready to replay". The recorded material includes Alex Albert's session "The capability curve". The event where all of this was captured was Code w/ Claude 2026 San Francisco.